**Q: I ran `make reset` on the long-horizon coding agent demo, so everything from my last session should be wiped, including the saved agent state. Right?**

A: No, the agent state remains. LEARNINGS.md in the archived repository anthropics/riv2025-long-horizon-coding-agent-demo notes that `make reset` does not clear EFS, the Amazon Elastic File System storage at `/app/workspace/agent-runtime` that persists across container restarts. The target deletes only three things: the git branch, the SSM parameters and the S3 buckets. A stale `agent_state.json`, the file where `claude_code.py` writes `desired_state: "pause"` when a session completes, lives on EFS and survives the reset. The fix applied in `bedrock_entrypoint.py` handles it separately by deleting the file at the start of fresh sessions.